Marta, a contract software engineer, receives a brief for a desktop tool: designated staff accounts should enter Zoom meetings, capture what happens there, and pass the results to another system inside the company. She wants an outline before she estimates the work.

The closest match in the Zoom plugin, a partner-built Claude plugin in Anthropic's knowledge-work-plugins repository, is the "compliance-focused recorder assistant". It is one of four scenarios in the plugin's Meeting SDK Electron skill, which deals with Zoom meetings in Electron desktop apps. The scenario has three stages. First, operator accounts enter meetings through a controlled join flow. Next, the recording and raw data modules capture meeting artifacts. Finally, the data moves to an internal compliance pipeline.

Marta can divide her estimate the same way: the join flow for operator accounts, capture through the two modules, and the handoff to the internal pipeline.